**Showing users what went wrong with a skill file**

A person whose `SKILL.md` file has a flaw needs some way to see it, and a debug command, a log file or a spot in the UI can each serve. An agent implementing Agent Skills should keep loading skills whose flaws are only cosmetic, while keeping a record of what it noticed during parsing and validation so that the user can be shown it. Those recorded findings are the client's diagnostics.